**We already use Claude Fable 5.2. Can anyone with an account just start using Claude Mythos 5.2 too?**

No, access is restricted. Claude Mythos 5.2 is offered only to organizations that have been verified through one of Anthropic's verification programs, and the Cyber Verification Program is one example. To request access, either apply to the program that covers your use case or contact your account team.

Claude Mythos 5.2 offers the same capabilities as Claude Fable 5.2 and shares its specifications and pricing. That means the same 1M-token context window, the same 128K-token maximum output, and the same $8 input and $40 output price per million tokens.